Before signing out a Claude Enterprise member, expect the result to go beyond your own organization. Each sign-in session ends, whatever browser or device holds it. Any phone, computer, or browser registered as trusted for sensitive actions loses that status until the person registers it anew. Both are tied to the person's Claude account, which is why other organizations and an individual plan are affected as well. This behavior belongs to `POST /v1/organizations/users/{user_id}/sign_out`, the Admin API's member sign-out, currently in beta.